**Eight cases is too few, three hundred too many**

Eight inputs make a fragile first eval for a Claude app: run once each, one case flipping from pass to fail shifts the pass-rate by 12.5 points. Three hundred inputs cause the opposite trouble, because the owner who must approve them will stop reading long before the end, which hollows out the approval. Something between those extremes gives a steadier score and still gets read, with room to grow the set afterward. The recommended first-eval range is fifteen to a hundred inputs.